A newly hired administrator at a logistics firm inherits a Claude Desktop configuration containing `coworkSessionRetentionDays`. A colleague's notes use a different name for what seems to be the same automatic cleanup of old tasks, and she is unsure whether to rename it. Some warehouse PCs run older versions of the app.

They are two names for one key. Before Claude Desktop 19.28495.0, the "Task retention period" key is named `coworkSessionRetentionDays`. Its current name is `taskSessionRetentionDays`, and later versions read both names.

The inherited entry therefore still works on updated machines, and it is the name that versions before 19.28495.0 use, so she keeps it while the older PCs remain. Under either name, the key deletes tasks with their uploads and outputs after 1 to 3,650 days without activity. It has existed since version 1.52386.0 and applies only in third-party mode.